A product manager has been handed a blue grid of numbers from a ticket-sorting experiment and cannot tell whether it is good news. The grid is a confusion matrix, which counts true categories against predicted ones, and the Claude Cookbook guide "Classification with Claude" (May 19, 2024) explains how to read it. The diagonal holds the correct predictions, where the predicted label matches the true label. Cells away from the diagonal are errors.

The guide's random classifier, a Python function that picks any of 10 insurance ticket categories by chance, produces predictions scattered across all categories with no meaningful pattern. A structured classification approach should show a much stronger diagonal, which indicates that it is distinguishing the categories rather than guessing. The manager should therefore check first whether the counts gather along the diagonal or spread out as they do in the random run.